**I want to give Claude Cowork a fair try without overhauling my whole routine. Where should I begin, and is it normal if it feels clunky?**

Austin Lau of Anthropic closed his June 2026 article on Claude Cowork with a small starting point: pick one repetitive task you do every week, try Claude Cowork on it, and see what comes back. Some clunkiness is expected, since he notes that the first few tasks might feel a little awkward. After a few tries, he says, you'll quickly go from "how do I use this" to "what do I hand it next." Claude Cowork is a tab in the Claude desktop app, where you describe an outcome, step away and come back to finished work.